Exempting `elm.relay.anthropic.com` and `maple.relay.anthropic.com` from TLS interception does not always mean that `api.anthropic.com` may follow. For a Claude Enterprise MCP tunnel, that hostname has to stay intercepted at the forward proxy whenever your organization enforces network-level access control with Tenant Restrictions. In the same situation, confirm that the tunnel's owning organization is included in the Tenant Restrictions list.